Clicking through settings by hand is not an option for a print shop's quote-writing bot, whose workspace changes all run from Python. The developer needs the one call that disconnects the shop's Amazon S3 bucket, plus a way to see the result.

For customer-owned storage under Enterprise Frontier Safeguards (EFS, in beta), that call is a workspace update in the Admin API, using the credentials from the storage setup:

```python
import anthropic

client = anthropic.Anthropic()

workspace = client.beta.organization.workspaces.update(
    "wrkspc_01JwQvzr7rXLA5AGx3HKfFUJ",
    inference_data_privacy={
        "safeguards_storage": {"type": "internal"},
        "human_review": {"type": "enabled"},
    },
    betas=["efs-2026-10-01"],
)

privacy = workspace.inference_data_privacy
if privacy and privacy.safeguards_storage:
    print(f"safeguards_storage: {privacy.safeguards_storage.type}")
```

The printed `safeguards_storage.type` comes from the returned workspace and shows the setting. The `human_review` line should stay: `enabled` switches Anthropic Human Review back on, and Anthropic might refuse a detach that leaves Anthropic Human Review off.